Deleting a customer-managed encryption key (CMEK) in your key management service (KMS) leaves Anthropic unable to recover the Claude data that the key protects. Scheduling the key for deletion or destroying its key material has the same listed outcome. Anthropic can't undo any of these three actions, because it keeps no copy of your key.